Deep reasoning and respect for organizational constraints are the two qualities that, in one Anthropic customer's view, suit Claude to enterprise software work. The customer is Qodo, which builds code review and testing products on Claude, and the view concerns Claude in general rather than a named version. Its Product Manager, Avishay Bikowsky, said that this ability "makes it a strong foundation for enterprise-grade development."